Lost credentials and the return of removed access are two risks of taking self-hosted Claude Managed Agents back to its pre-upgrade release. Both apply to deployments that use workload authorization grants. For that reason, operators with grants should go through the grant-specific rollback rules ahead of any further rollback work.